**What a database layer can silently change**

Collapsed spaces inside a text, a number written differently, a coerced key, a string turned into a block: each can appear when chat history passes through an ORM, dataclasses or a normalizing function and is rebuilt for the next Claude API request. The preserved-thinking check on models such as Sonnet 5.5+ forgives only a limited, listed set of differences, so such drift can invalidate later reasoning. Avoiding it means persisting wire bytes, with `messages` saved as sent and assistant content saved as received.